The author of a chess-coaching tool on Claude Opus 4.5 wants the model to reason through a position before it recommends a move. She switches reasoning on, the call succeeds, and yet the response contains no reasoning whatsoever. Her request still ends with an `assistant` message reading `Best move:`.

That last message is a prefill, meaning text placed at the end of `messages` for Claude to continue. On Claude 4.5 and earlier models, pairing a prefill with extended thinking (`thinking.type` set to `enabled`) raises no error. The Claude API instead treats thinking as off, so no `thinking` block appears in the response. Nothing fails, which makes the cause easy to overlook.

Because the prefill is what disables thinking here, she should remove it, finish `messages` with a `user` message, and describe the desired format in the request's `system` field.